The iOS Session Join Pattern, a Swift example for the Zoom Video SDK in the Zoom plugin for Claude, ends with notes, one of which concerns the token passed when joining a session. It reads: "Keep token expiry handling (refresh/rejoin) explicit." The example's `joinSession` function fetches that token once at the start, and its code contains no refresh or rejoin logic.

```swift
let token = try await tokenClient.fetchVideoToken(sessionName: sessionName, userName: userName)
```